**Forwarding a Safety Case as-is to the customer it names. Fine?**

No. Under Enterprise Frontier Safeguards (EFS), a Safety Case that names one customer's user profile can also list messages from your other customers. Suppose a case names the profile of a customer called Northwind and lists five messages, two of which you sent with a different customer's profile. Northwind should see only its three. Before showing the case to anyone, keep only the messages you sent with that customer's user profile and remove the rest. Your platform's log of message IDs tells you which customer each message belongs to, so look up every message ID in the case there before you share it.